Date and type together decide whether a linked organization can hold a duplicate of a parent-level event in the Compliance API Activity Feed. On date, anything earlier than December 2026 is excluded, since copies are not backfilled. On type, the event must be `user_logged_out`, `social_login_succeeded`, `magic_link_login_succeeded`, `magic_link_login_failed`, `sso_login_succeeded`, `sso_login_failed`, `org_compliance_api_settings_updated`, `org_connector_domain_guard_updated`, `org_domain_sso_enforcement_updated`, or `org_sso_toggled`. No type outside those ten is copied.